A developer on the legacy Claude Opus 5.5 who wants a cheaper base rate keeps the 1M context window and the 128K synchronous max output with any current Claude model. Paying $2 input and $10 output per million tokens means Claude Sonnet 5.6. Pricing that starts from $0.10 and $0.50 means Claude Haiku 5.5. An unchanged $4 and $20 is Claude Opus 5.6, and the highest rate of the four, $8 and $40, is Claude Fable 5.2.